**Where to get token and duration numbers for skill evals in Claude Code**

Token counts and durations for an Agent Skill eval run in Claude Code have to be copied down right away, since nothing else persists them. A person who runs each test case as a subagent, which gives every run a fresh context, finds the numbers at the moment the subagent task finishes. They appear as `total_tokens` and `duration_ms` in the task completion notification, and they belong in the run's `timing.json`.